**Forum thread: "My advisor_tool_result parser finds nothing in a session"**

**Question.** I've used the advisor server tool on the Messages API for a while. I moved the same workload to Claude Managed Agents (beta, header `managed-agents-2026-04-01`), with a `claude-sonnet-5` agent and `claude-opus-5-6` as its advisor. My parser looks for `advisor_tool_result` blocks and never sees one. What changed?

**Accepted answer.** The delivery channel changed. In Managed Agents, advice reaches the session's primary thread through thread events, specifically `agent.thread_message_received`, and `advisor_tool_result` blocks aren't used. Configuration differs as well: the `advisor` setting in the `multiagent` block has no `max_uses`, `max_tokens` or `caching` field.

Two things you already know still apply. The first is the split between plaintext and redacted results. With `claude-opus-5-6` advising, every client surface shows this in place of the text:

```json
[{"type": "redacted"}]
```

Your agent still reads the full advice server-side. If you want it readable on the stream, choose a plaintext advisor such as Claude Opus 4.8, though some agent models pair only with advisors that redact. Advisor thinking isn't exposed in either case.

The second is the model compatibility table, which defines valid pairings on both surfaces. The advisor has to meet a minimum capability level and be at least as capable as the agent's model. Managed Agents verifies this when you save the agent and when you create a session, rejecting a bad pair with a 400 validation error. It verifies once more at the start of each consultation, where a bad pair fails that consultation while the session continues.

**Follow-up comment.** Write the new parser to take both `text` and `redacted` blocks, because a model's policy can shift with no API change. Don't send a `redacted` block back in your own events, since that returns a 400 validation error. Advisor models also aren't available on Amazon Bedrock.